A university computing lab is rolling out Claude Code to its teaching machines. The lab manager, Dr. Osei, hasn't chosen which plugin catalogs to support yet and wants none available until she does. A colleague assumes that leaving the settings blank is the strict option.

It is the opposite. The managed-only key `strictKnownMarketplaces`, the allowlist of plugin marketplace sources, is unset by default, and then users can add any marketplace. Dr. Osei needs an empty array in `managed-settings.json`:

```json
{
  "strictKnownMarketplaces": []
}
```

An empty array is a complete lockdown. It blocks every marketplace source, including the official Anthropic marketplace. Like any value of this allowlist, it also stops Claude Code loading `@skills-dir` plugins from `~/.claude/skills/` and a project's `.claude/skills/`. When she has picked her sources, she can add one entry for each.